A trailing newline is a `\n` at the end of a string. Claude 4.5 and later models, Claude Haiku 5.5 among them, keep trailing newlines in the string parameters of tool calls. Exact-match logic carried over from Claude Haiku 3.5 or Claude Haiku 3 must allow for this. One way in Python:

```python
def matches(param: str, expected: str) -> bool:
    return param.rstrip("\n") == expected
```